**Q: How long do Claude Managed Agents transcripts stick around, and does self-hosting change the data retention picture?**

A transcript stays until you delete it. Sessions, the running agent instances that perform tasks, are stateful resources, so their transcripts persist and removing them is up to you.

As for zero data retention (ZDR), Claude Managed Agents isn't eligible. The single exception is self-hosted Managed Agents under Legacy ZDR. Both parts of that exception matter: it names self-hosted Managed Agents, and it names Legacy ZDR specifically. Sessions that run in an Anthropic-managed cloud sandbox fall outside it. Managed Agents is currently a beta feature.